Setup and authentication have their own group of tools in Revolut LTD.'s Claude plugin. Three of the names refer to keys and authentication: `generate_keypair`, `configure_api_key` and `check_auth_status`. Three more refer to instructions, setup and installation: `get_instructions`, `get_trading_setup` and `get_cli_install_command`. All six belong to the Revolut X plugin in the Claude marketplace.